**Background workflows in Claude in Chrome**

Background workflows are the way the Claude in Chrome extension carries out complex, multi-step work while the user does something else. Claude keeps working when the user switches tabs, on the condition that Chrome stays open. With notifications enabled, the user receives an alert when Claude requires permission and when Claude completes a task.